A woman who runs a small landscaping crew has fifteen minutes on a Friday to decide whether this period's pay can go out. She wants one document to read before she agrees, and she wants to know what shape it will take each time.

Anthropic's Small Business plugin, published in the anthropics/knowledge-work-plugins repository on GitHub, includes a skill called payroll-prep. Its reference file `small-business/skills/payroll-prep/reference/run_sheet_format.md` defines the payroll run sheet, described as "What the owner looks at before saying yes." The format lays out a block for each person, a totals block, a variance line, a cash line and a closing approval question. In Claude Code she would install the plugin like this:

```bash
claude plugin marketplace add anthropics/knowledge-work-plugins
claude plugin install small-business@knowledge-work-plugins
```

The plugin's README notes that it does not provide financial, tax, legal or HR advice, so she still reviews the output herself.